**The Claude Desktop changelog RSS feed**

The Claude Desktop changelog has an RSS feed, and subscribing to it tells administrators about each release when it comes out. It is useful in third-party (3P) deployments on the slower `staggered` channel, because Anthropic usually moves that channel to the release the changelog dates to the Thursday before. Knowing about a release on arrival gives an administrator time to tell users before their devices are likely to receive it.